**Q: Someone told me the Schwab Advisor Services connector lets Claude look up preferences and authorizations too, not just holdings. True?**

True. The Schwab Advisor Services connector for Claude has four list tools in that area:

- `schwab-as-list-costbasis-preferences`
- `schwab-as-list-document-preferences`
- `schwab-as-list-preferences-and-authorizations`
- `schwab-as-list-standing-authorizations`

Two of the names refer to a specific kind of preference (cost basis and documents), one combines preferences and authorizations, and one refers to standing authorizations. Among the get tools there is also `schwab-as-get-standing-authorization-detail`. Because the connector provides read-only access to Schwab Advisor Center information, these tools retrieve data rather than change it, within the user data access permissions that the advisor's firm has established.